To find out how well a prompt for Claude performs, you need two things in hand: the prompt itself and test inputs to try it against. Write the prompt first, then produce the test data that will exercise it. These two steps, in that order, are the opening of a custom prompt evaluation workflow, as taught in Claude Academy's "Claude with Google Cloud's Vertex AI" course, where the prompt being tested helps users write code for AWS.